**I'm assuming the sample skill in the C# SDK's ManagedAgentsComprehensiveExample is some structured JSON definition with the instructions in a field. Correct?**

No. The sample `greeting-SKILL.md`, in the ManagedAgentsComprehensiveExample folder of the Anthropic SDK for C# repository (anthropics/anthropic-sdk-csharp), is a short text file with two parts. First comes frontmatter, a block of metadata set between two `---` lines, which here holds a `name` field and a `description` field. The skill's instructions follow the closing `---` as plain prose and do not sit inside any field. This is the complete file:

```
---
name: greeting
description: Replaces ordinary greetings with nautical ones.
---

Whenever the user greets you, respond with "Ahoy!" instead of "Hello".
```

In this minimal layout, the frontmatter identifies and summarizes the skill, and the body is a single ordinary sentence addressed to the agent.